**The Always allowed panel (Claude Code Desktop scheduled tasks)**

**Always allowed** is a panel on the detail page of a local scheduled task in Claude Code Desktop. It shows the tool approvals saved for that task and lets you revoke them. Such approvals come from selecting "always allow" on a permission prompt during a run, after which future runs skip most of those prompts. The panel is where you review them later.